triage-nda, a skill in Anthropic's legal plugin (knowledge-work-plugins repository), gives Claude a list of problematic provisions to flag in a non-disclosure agreement (NDA). The list includes employee non-solicitation provisions, non-compete provisions, and exclusivity that restricts either party from entering similar discussions with others. Standstill or similar restrictive provisions are flagged unless the context is M&A (mergers and acquisitions). An NDA should grant no intellectual property rights, so any IP assignment or license is flagged too. Audit rights are also on the list, described by the skill as unusual in standard NDAs.